**Keeping Claude quiet in a Slack channel even if it's added back**

Taking Claude out of a Slack channel needs only one command:

```
/remove @Claude
```

Making sure it stays silent after being re-added depends on how the Claude Tag settings look. Where the **Slack** page shows one **Respond in channels** switch and no per-channel switches, the admin pairs the removal with a blocked channel pattern covering that channel's name. Where per-channel switches exist, the setting that ends Claude's responses in the channel, regardless of later re-adds, is the **Enable Claude Tag in this channel** switch, turned off.